**Naming an MCP server in a Claude Code prompt**

Putting a Model Context Protocol (MCP) server's name in your prompt guarantees that a Claude Code request goes through that server. Without it, another tool able to answer the same question, such as web fetch, could be used. With a server registered as `claude-code-docs`, the prompt could read:

```text
Use the claude-code-docs server to look up what MCP_TIMEOUT does
```

In ordinary work the name is unnecessary, because Claude selects relevant tools on its own during a Claude Code session.